At a company that makes industrial control software, a staff engineer is writing a model-selection memo with two rows: Claude Fable 5.1, which a log-analysis tool already uses, and Claude Mythos 5.1, which the team may apply for. Each row has an empty cell labeled "vendor's safety testing," and she has set aside an afternoon to find two reports.

She needs just one link. Anthropic's system card, the document that records safety evaluations and deployment decisions, covers Claude Fable 5.1 and Claude Mythos 5.1 together: https://www.anthropic.com/claude-fable-5-1-mythos-5-1-system-card. She pastes that URL into both cells.

Her memo also notes the access condition. Claude Mythos 5.1 offers the same capabilities, specifications and pricing as Claude Fable 5.1, but only to organizations verified through Anthropic's verification programs, such as the Cyber Verification Program.